**My teammate says I must create an API key before Claude Code will run in Android Studio. I only have a Pro subscription. Am I stuck?**

No, your teammate is mistaken, and Pro is enough. Claude Code in JetBrains IDEs such as Android Studio doesn't require an API key. It works with either of these:

- any paid Claude subscription: Pro, Max, Ultra, Team or Enterprise
- a Claude Console account

Authentication happens by logging in. The first time you run the `claude` command, Claude Code prompts you to log in, and you use your subscription or Console account at that point. With the Claude Code CLI and the JetBrains plugin both installed, open the IDE's integrated terminal and run:

```bash
claude
```

A subscription has to be one of the paid plans to qualify.